**Q: Login at our identity provider finishes, but Claude Desktop rejects the callback because of its referrer. How do I find out which host it objects to, and how do I allow it?**

Check the app log, which names the rejected host. Then add that hostname to `additionalRedirectReferrerHosts`.

In Claude Desktop on 3P (third-party inference) with Google Cloud's Agent Platform, formerly Vertex AI, this is a string attribute of `inferenceVertexWorkforceOidc`, the object that describes your OpenID Connect identity provider for Workforce Identity sign-in. The app accepts the authorization URL's host as the referrer of the sign-in callback, and the attribute lists hostnames that are also accepted. Separate several hostnames with spaces, for example `sso.example.com mfa.example.com`.